**Smooth motion across GIF frames**

Moving an object from 0 to 400 smoothly, rather than at a linear rate, takes two lines per frame. The first turns the frame index into progress between 0.0 and 1.0 with `t = i / (num_frames - 1)`. The second passes that progress along with an easing name:

```python
y = interpolate(start=0, end=400, t=t, easing='ease_out')
```

Besides ease_out, the names accepted are linear, ease_in, ease_in_out, bounce_out, elastic_out and back_out. The `interpolate` function comes from `core.easing`, part of the slack-gif-creator skill in Anthropic's anthropics/skills repository.